**To stop further spending, can I set a Claude Managed Agents session's cap to exactly what it has used so far?**

An equal value isn't accepted. On a Claude Managed Agents (beta) session created with a budget, a replacement cap may sit above or below the current one, but it must be strictly greater than the session's consumed list cost. The field is `max_list_cost` (`maxListCost` in Java and PHP, `MaxListCost` in C# and Go), and its amount is in cents, so "500" is $5. As an example, take a session capped at "2000" that has consumed $5 of list cost. You can cut its cap to "600", or raise it to "3000", but "500" is rejected because it only equals the amount already consumed.